# Questions from a leadership meeting about Claude Cowork adoption

**How many people are using Claude?**
Take the overall active users figure. Where members have the unified Claude experience, which combines Chat and Cowork on Enterprise plans, adding the products together is the wrong way to count people.

**What tells us that Claude Cowork has been adopted?**
Four measures address basic use: activation rate, calculated as logged in over licensed; weekly actives by cohort; return rate, defined as week-2 retention; and the number of days between training and a first real task.

**Logging in is easy. How do we see real engagement?**
Depth has its own four measures. Track sessions per active user, participation in help sessions, touchpoints between champions (enthusiastic adopters who support their peers) and users, and the uptake of advanced features, namely connectors, skills and plugins.

**Can the admin dashboard's cards show advanced-feature uptake?**
They give only part of the picture. The Top connectors and Top skills cards in the claude.ai admin dashboard exclude usage reported under `Chat and Cowork unified`, the category used for members who have the unified experience.

**What evidence shows a return on the rollout?**
An organization can collect hours re-allocated per week, named wins for each cohort, a record of the workflows that now run on Claude, and a comparison of cost to value. The hours figure is self-reported, and it should be presented that way.